An IT administrator at a mid-sized architecture firm had blocked the phone apps for several staff members months ago. She wondered whether those people could still open a browser on a phone or tablet and reach the company's Claude organization that way.

The Claude changelog entry of Dec 9, 2026 addressed this. On Claude Team and Enterprise plans, the mobile access setting controls access to an organization from the Claude mobile apps. As of that announcement, the same setting also covers three more things: claude.ai in phone and tablet browsers, push notifications to the mobile apps, and Claude Duet voice calls. For the administrator, this means the browser route on a phone or tablet falls under the restriction she had set, along with notifications and calls.